**Q: We're moving one of our Claude Enterprise Owners onto a custom role that has Owner access turned on. I was going to flip him to "Custom" today and sort out groups later this week. Any problem with that order?**

Yes, do it the other way around. Owner access (beta), which gives a custom role all of an Owner's admin permissions, applies only to users who meet two conditions: their role is set to "Custom," and they are in a group assigned to that custom role.

Changing an Owner's role to "Custom" removes their built-in Owner access. If he isn't in the group yet, he has neither the built-in access nor the custom role's Owner access. Add him to the group first, then change his role.